**Retrieving past call metrics and tracked locations from Zoom Phone**

Metrics for past calls in Zoom Phone are available through GET `/phone/metrics/past_calls`, which the Dashboard API identifies as `listPastCallMetrics`. An application that wants the list of tracked locations sends a different request:

```
GET /phone/metrics/location_tracking
```

Here the URL says `location_tracking` while the operation ID is `listTrackedLocations`. Both paths are appended to the Zoom API base URL, `https://api.zoom.us/v2`.